**Telling one 403 from another when listing tunnels**

Chen Wei supports an automation service that lists her organization's MCP tunnels. Some requests fail with HTTP 403, and the service logs only the status number, which leaves her guessing.

The service calls `GET /v1/organizations/tunnels` on the Anthropic Admin API. This endpoint has one error code of its own, `sandbox_egress_restricted`, which comes with HTTP status 403. The code is the value of `error.details.error_code` in the response body, so Chen Wei should log that field and compare it with `sandbox_egress_restricted`.

Her handler should not assume that every failure carries this code, because any method can also return the general HTTP errors of the Claude API. The endpoint itself is deprecated and will be removed after a migration window; new integrations should use `/v1/tunnels` on the Claude API.